`allowedEgressHosts`, `taskSessionRetentionDays`, `workspaceVmDiskSizeGB`, and `workspaceVmIpv6Enabled` are the newer names of four Claude Desktop managed settings. They stand for `coworkEgressAllowedHosts`, `coworkSessionRetentionDays`, `coworkVmDiskSizeGB`, and `coworkVmIpv6Enabled`, in that order. With v19.56994.1 (2026-12-22), the settings reference, the policy templates, and the Setup window's macOS and Windows exports began to show the newer names. Either name works from 19.28495.0 on. Versions before 19.28495.0 read only the old names, and on Linux they can refuse a whole settings file that holds a new one.